Tomás joined a logistics company last week and uses his own unmanaged laptop. His manager messages him: "Is Claude Code picking up the company configuration on your machine?" He starts hunting through folders for a policy file.

The quicker answer is inside Claude Code. The company uses server-managed settings, a Claude for Teams and Claude for Enterprise feature in which an Owner defines the configuration on claude.ai and Claude Code fetches it from Anthropic's servers.

In a Claude Code session, Tomás runs `/status` and reads the `Setting sources` line. When server-managed settings apply, that line lists `Enterprise managed settings` with `remote` in parentheses. He can copy the line into his reply as confirmation that the server-delivered configuration is among his session's sources.